Farida runs a small travel desk, and most of her customers ask about availability, prices and waitlisted tickets on Indian Railways. She wants to see whether a Claude connector has tools for those topics. RailCore lists six that concern seats, fares and PNRs:

```
check_seat_availability
find_confirmed_seats
get_fare
check_pnr_status
track_pnr
stop_tracking_pnr
```

RailCore checks seats and fares for a class, shows confirmed options when the class is waitlisted, and can track a PNR for alerts when the waitlist moves or the chart is prepared. Two limits affect her work. Seat checks pause during IRCTC's nightly maintenance, about 11:45 PM to 12:20 AM IST, and RailCore cannot book, cancel or pay for tickets.